**Q: Long agent runs tend to wander, in my experience. How does the riv2025-long-horizon-coding-agent-demo organize a multi-hour build?**

Its system prompt structures the work into phases. In Phase 2a the agent writes the AWS CDK infrastructure code plus stubs. It then waits for CI/CD. Phase 2b covers the full handlers, and Phase 3 builds the frontend.

The repository's onboarding guide says that the agent, which runs on `us.anthropic.claude-opus-4-6-v1` via Amazon Bedrock, is incentivized by phase completion and not by instructions alone: each phase has a clear deliverable that unlocks the next one. The guide names this pattern "incentives over instructions" and calls it the most important design lesson in the codebase. The phase ordering lives in `prompts/system_prompt.txt` of the now archived repository.